**Q: I keep seeing a CircleCI entry in the Claude marketplace. What is it for?**

The CircleCI listing at claude.com/marketplace/plugins/circleci is a connector that lets you work with your CI/CD (continuous integration and continuous delivery) pipelines from inside Claude. Its stated purposes are managing pipelines, debugging failed builds and optimizing test suites, and the listing says no terminal is required for any of that. You describe what you want in ordinary conversation, such as checking on a build, and Claude works with your CircleCI data to answer. The listing page carries an "Add to Claude" button for adding it.